**Do workflow runs send thread webhooks too, or is that only for regular multiagent sessions?**

They send them. Each thread of a workflow run in Claude Managed Agents emits all three thread webhooks (beta): `session.thread_created`, `session.thread_idled` and `session.thread_terminated`. Workflow threads terminate when the server archives them, which happens by the end of the run, so expect termination events for them.

Workflow runs are one of three origins of `session.thread_created`. The event also fires when an additional agent, called by the agent that the session runs, is starting work, and when the session's advisor is being consulted. A handler for this event should allow for any of the three.